Next week, a furniture retailer plans to let agents generate assembly-guide drafts on its Azure Kubernetes Service (AKS) cluster. The developer has a checklist from another cloud and needs the Azure equivalent.

Self-hosted Claude Managed Agents runs its sandbox pods, where agent tools execute, on an AKS node pool with Pod Sandboxing. Label that pool's nodes `cma.anthropic.com/sandbox-node=true` and taint them `cma.anthropic.com/sandbox-node=true:NoSchedule`. Then tell the chart which platform and network policy engine it's on, in `cma-values.yaml`:

```yaml
platform: aks
aks:
  networkPolicy: azure
```

The value of `aks.networkPolicy` must name the engine that the cluster uses: `cilium`, `calico`, or `azure`. The cluster also needs a network plugin that enforces NetworkPolicy, and the upstream Agent Sandbox controller with its extensions. Leave room in the schedule to test the chart on this cluster before agents take on real work.